**Decision guide: setup, system or credentials?**

When a Zoom Video SDK app for Windows fails early, the symptom suggests where to look. The branches below follow the "Common Issues" guide in the Zoom plugin for Claude.

**Does the project fail to compile?** Look at include order and missing headers, which the guide lists as the likely cause of build errors. If the message is about an abstract class, delegate methods are missing.

**Is a DLL involved?** "DLL not found" means the DLLs were not copied, so copy the SDK's `bin\` folder to the output directory. Among the SDK's `ZoomVideoSDKErrors` result codes, 5 (Load_Module_Error) means a DLL failed to load, and you should check that the DLLs are present. Code 6 (UnLoad_Module_Error) means a DLL failed to unload, and no solution is listed for it.

**Is it memory or an argument?** Code 4 (Memory_Error) is a failed memory allocation, so check system resources. Code 7 (Invalid_Parameter) is a bad parameter, so check for NULL pointers and check the HWNDs (window handles).

**Is the code between 1001 and 1005?** These are authentication errors. Check the JWT token on Auth_Error (1001), provide credentials on Auth_Empty_Key_or_Secret (1002), and verify them on Auth_Wrong_Key_or_Secret (1003). Auth_DoesNot_Support_SDK (1004) calls for a check of the SDK version. Auth_Disable_SDK (1005) goes to Zoom support.

**Is the code 3001?** The token can be at fault here too, because this failed join is caused by an invalid JWT token or session name. Verify that the token is valid and unexpired, that the session name matches it, and that its role (host or attendee) is correct.